The URL that the `confirm` approval callback sees for a tab comes from what the driver last reported, never from a look at the browser itself. For that reason a driver for `browser_toolset_20260801`, the beta browser toolset of the Anthropic TypeScript SDK, follows strict tab rules. Its report flags one tab, and only one, as `active`, and the flag reflects reality. Members that take `tab_id` honor the value they receive. Opening a tab adds a further condition: the `new_tab` call fails unless the tab it created is then the sole active tab.